The `/cma-server/` paths are what the new release of self-hosted Claude Managed Agents calls after an upgrade from 0.16.0 or earlier. If your proxy or firewall has rules for `/cma-onprem/` paths, write the same rules for `/cma-server/`, or requests to the new release can fail. Don't delete the `/cma-onprem/` rules in the process: old sandboxes still depend on them, and so does the console on your server.